**Some Claude Tag API error bodies have `error.details.error_code` and some don't. Is my SDK dropping it?**

An absent code is normal. The Claude Tag API, a beta for Claude Enterprise organizations, reports failures in the same shape as other Claude API errors. The `error.details.error_code` field can appear where a single HTTP status has several possible causes, and it tells you which cause you hit. Look it up in the API's list of error codes when it's there. When it isn't, choose the fix from the HTTP status alone, so write your code to treat the field as optional.

Do check your SDK version anyway. If you call this API through an SDK or the `ant` CLI, installing the latest version comes before any other debugging.